**Normalizing Claude data with 200+ other applications**

Drift detection, continuous governance, and threat investigation across many applications can include Claude when its posture and activity data is normalized together with theirs. Obsidian Security does this, drawing on 200+ other applications plus Anthropic's Claude Compliance API. A Claude Enterprise organization that wants Claude covered first has its Primary Owner enable the Compliance API, then creates an access key and connects to the security platform.